**Claude Code requests blocked at a self-hosted gateway**

A developer's Claude Code requests can be stopped by the organization's self-hosted gateway once spending hits a cap configured there by an admin, whether that cap belongs to the developer alone or is shared. Two things end the block. The admin can raise the cap, or the cap can reset, though a reset restores access only when the cap is above $0. The developer learns about the block through a spend limit message from the Claude apps gateway.